**Pitfall: a non-semantic version after semantic versions (MCP Registry)**

A non-semantic version string is one that does not conform to semantic versioning, such as `2025-06-18`. In the MCP Registry (preview), publishing such a string for a Model Context Protocol (MCP) server that has been using semantic versions causes the new version to be marked "latest". This holds even if the new version would otherwise be sorted before the existing semantic version strings.